**When my team answers a Safety Case, what category does our reply fall into? I assumed it gets filed with the Transcripts that only we read.**

Your reply is a Safety Case Response, and it belongs to Safety Correspondence, not Transcripts. Enterprise Frontier Safeguards (beta) uses that name for three things together: Safety Cases, Safety Notices, and your Safety Case Responses.

The readers differ from those of Transcripts. Both your team and Anthropic can read Safety Correspondence, whereas Anthropic's identities can't read the Transcripts in your bucket. The contents differ too. A Transcript is a readable copy of a prompt and response, while Safety Correspondence never contains your prompts or responses.